Over many chats, Duncan has told Claude about his bakery's suppliers and seasonal menu. When he asks it to build an ordering spreadsheet, he doesn't have to repeat any of that. Yet details from an inventory job that Claude Cowork ran purely on his laptop don't show up in the new work.

Both results match how memory behaves in unified Claude, the experience where chat and Cowork share one conversation. Claude draws on memory from your chats in the tasks it carries out for you, which is why the supplier background was available. Memory from Cowork tasks that ran only on your computer stays with those tasks.

If Duncan needs the inventory details for the spreadsheet, he can state them in the new conversation. He can also return to the older task, which is listed with his chats in **Recents** (claude.ai/chats).